`CLAUDE.md` files form a hierarchy in the Claude Agent SDK, alongside the `system_prompt` option (TypeScript: `systemPrompt`). Claude Managed Agents (beta) does not reproduce that hierarchy. Both map to one string on the agent, named `system` in Python, `System` in C# and Go, and `system_` in Ruby.

```python
agent = client.beta.agents.create(
    name="weather-agent",
    model="claude-opus-5-6",
    system="You are a concise weather assistant.",
    tools=[...],
)
```